**Stale catalogs and reloads when installing Claude Code plugins**

Two parts of plugin installation changed on August 4, 2026, with Claude Code 2.1.221. Running `/reload-plugins` stopped being required every time, because a plugin installed from `/plugin` activates right away when it is safe to do so. A stale marketplace catalog also stopped leading straight to a "not found" report, since the catalog is refreshed and the attempt repeated first by `/plugin install`.